Suppose a user asks Claude to categorize last month's transactions in QuickBooks. Claude proposes the change, the user reviews it, and three choices appear: "Allow once," "Always allow," and "Decline." Cowork words them differently: "Allow for this task," "Allow for all tasks," and "Deny." This is the approval flow of Intuit QuickBooks in Claude, a plugin offered in the United States. Connector settings determine, tool by tool, when Claude asks first, and a log is kept of changes. With "Always allow," Claude can act without asking every time.